**Q: I was under the impression that Claude's data residency choices cover only the United States and Europe. Have I got that right?**

No, the list is longer. The residency option on the Claude Platform has regions in four areas: Asia-Pacific, Canada, Europe, and the United States. Residency here means two choices, both made on the customer's cloud provider: where the data is stored, and where requests are processed. Anthropic's Claude Platform page puts it this way: "On your cloud provider, choose where your data is stored and where requests are processed, with regions in Asia-Pacific, Canada, Europe, and the United States." Anthropic groups residency with its other controls and safeguards for customer data.